An above-level student might argue the opposing claim (perspective shift), compare theme with a second text (cross-text synthesis), or write an original piece in the author's style (open generative task). The student could also examine the reason for an author's choice and its effect (author's craft analysis), generalize about genre (structural insight), or take on a genuine concept from a higher-grade standard beyond its vocabulary (forward-standard preview). At least one of these six types is required for a real English language arts extension under rule R7 of Anthropic's `k12-lesson-differentiation` skill.